Long pages raise two practical questions for a Claude Messages API application: how much fetched text to admit, and whether the answer should cite it. Each has an optional field in the web fetch tool definition. A token ceiling, say 100000, is written as `"max_content_tokens": 100000`; it is approximate, cuts off excess text and does not cover binary content like PDFs. Citations for the fetched material are turned on with `"citations": {"enabled": true}`, an option that web fetch in Claude Managed Agents does not have.